**Q: I told my lab that our free Standard seats on the Claude Team plan for scientists stay free for good. Was I right?**

Not quite. The discounted pricing on the Claude Team plan for scientists, $0 per user per month for Standard seats and $15 per user per month for Premium seats, is available for 12 months from when you sign up. Once those 12 months end, seats renew at the then-current price for this plan, meaning whatever the plan costs at that time. Today's rates therefore aren't promised for a second year. Anthropic notifies workspace admins before the renewal happens, so your admin is the person who will hear about it in advance.